Emails, landing pages and blog posts are the three content types across which Claude can analyze how a HubSpot campaign performed. A marketer asking Claude about a campaign's results across those formats would be relying on HubSpot customer context brought into Claude. That capability comes from the HubSpot integration for Claude, found in the Claude marketplace at claude.com/marketplace/plugins/hubspot.